The `handbook-updates` skill in Anthropic's employment-legal plugin gives Claude three instructions for when matter workspaces are enabled. It loads the active matter's `matter.md` for matter-specific context and overrides. It writes outputs to the matter folder:

```
~/.claude/plugins/config/claude-for-legal/employment-legal/matters/<matter-slug>/
```

It never reads another matter's files unless `Cross-matter context` is `on`.